**Setting effort from the keyboard**

Effort could be set with a keyboard shortcut starting in Claude Code 2.1.354 (December 21, 2026), with some limits. The Claude apps gateway did not get it, and neither did the Claude API when telemetry is off. On clouds, only the newest models were covered. Apple Terminal users press Ctrl+X followed by = or -, and the standard shortcut is Shift+Up/Down.